Before trying a new reporting tool, a research coordinator wants to know what his lab colleagues will actually see when they open the link. He worries about a sprawling document padded with empty sections nobody asked for.

The project-artifact plugin for Claude Code produces its status page as one self-contained HTML file organized into tabs. The page carries an overview with success criteria, the workstream sequence, and a "Next steps" strip that stays visible at all times. Background, plan, risks and FAQ tabs appear only when they earn their place, so a study with no open questions need not get an FAQ tab. A colleague reading any tab still sees the "Next steps" strip and can tell what comes next.